**`browser_toolset_20260801` in the Anthropic Python SDK**

`browser_toolset_20260801` is a toolset, which means it occupies one entry in the request's `tools[]` array but declares a whole family of member tools, among them `navigate`, `screenshot` and `left_click`. When the model calls a member, the response contains a `tool_use` block. That block's `name` field holds the member being called, for example `navigate`, and its `toolset_name` field holds the string `"browser"`. The SDK works with the toolset through the `client.beta.messages` namespace.